More than 11 million company profiles, given as "11M+" and described as double-validated, head the list of resources that one Claude marketplace plugin claims for identifying and analyzing relevant, high-potential companies. The same list adds over 20 years of technology research, proprietary taxonomies, unique scores, hidden signals and coverage of recent equity deals, which the listing itself labels "leading." These claims come from the marketplace page of CB Insights.